**Tool calls in a Claude Managed Agents session with async tools**

With async tools (beta, header `managed-agents-2026-04-01`), the agent works through scripts, and calls are the only way a script reaches files, the network and credentials. If the agent calls one of its tools outside a script, the call doesn't run, produces no event, and the agent gets an error. Calling a tool that the session lacks, such as one you removed, has that same result whether the agent or a script makes the call. A call to a tool of an MCP server that the API couldn't use fails as well, but it can have events.